The preview screen in an aircraft maintenance company's admin tool predicts how Claude will be configured in a Slack channel. It uses one function for every field: walk from the channel outward and stop at the first value. Two fields keep coming out wrong.

In the Claude Tag API (beta, for Claude Enterprise organizations only), that rule fits four of the six settings. `enabled`, `model`, `environment_id` and `guest_policy` each take the value of the nearest level that sets them, searching the channel, then its workspace, then the organization's Slack defaults.

The remaining two need their own branches:

- `instructions`, the standing guidance that Claude reads in every session, joins the text of every level, broadest first, with a blank line between.
- `reply_mode`, which controls how Claude takes part in the channel, uses only the channel's own value and is never taken from a broader level.